**Platform support for GitHub access in Managed Agents**

GitHub access lets a Claude Managed Agents session mount repositories in its sandbox and lets the agent connect to the GitHub MCP server for pull requests. Three platforms offer it, each in beta:

- Claude API
- Claude Platform on AWS
- Claude Models on Google Cloud (Anthropic managed)

The feature requires the `managed-agents-2026-04-01` beta header.